# Troubleshooting: HTTP 400 with error code -32020 from an MCP server

**Applies to:** Model Context Protocol (MCP) specification version 2026-07-28, HTTP transport.

**Symptom.** The server answers `400 Bad Request` with a body like this:

```json
{
  "jsonrpc": "2.0",
  "id": 1,
  "error": {
    "code": -32020,
    "message": "Header mismatch: Mcp-Name header value 'foo' does not match body value 'bar'"
  }
}
```

**What it is.** This is a `HeaderMismatchError`, a JSON-RPC error response made of `jsonrpc: "2.0"`, an `id` that may be absent, and an `error` whose code is fixed at `-32020`. The constant for that number is `HEADER_MISMATCH`. Over HTTP the status MUST be `400 Bad Request`.

**Causes.** The server rejected the request for one of these reasons:

- A value in an HTTP header differs from the corresponding value in the request body.
- A required header is missing.
- A required header is malformed.

**What to check.**

1. Read the `error` member, which is an `Error` object. Its numeric `code` and its `message` are always present, and the message is a short description that SHOULD be one concise sentence. In the example it names the header and both values.
2. Look for `data`. It is optional and its value is defined by the sender, so it may hold detailed error information or nested errors.
3. Compare the headers with the body, including `_meta`. The common params type, `RequestParams`, has the single required field `_meta` of type `RequestMetaObject`. Inside it, `"io.modelcontextprotocol/protocolVersion"` MUST match the `MCP-Protocol-Version` header on HTTP, or the server MUST return `400 Bad Request`.
4. Correct the differing, missing or malformed header value and send the request again.